An operations lead at a consulting firm has connected every tool the company uses and wants to understand which gets searched first when brand material is gathered.

To maximize coverage, the discover-brand skill in Tribe AI's Brand Voice plugin for Claude Cowork follows this order:

1. Notion AI Search
2. Confluence, for enterprise documentation
3. Google Drive, for official brand documents
4. Box, for cloud-stored brand documents
5. SharePoint/OneDrive, for enterprise files
6. Slack, for brand discussions and decisions
7. Gong, for conversational brand patterns
8. Granola, for meeting transcripts and notes
9. Figma, for design-embedded brand guidelines

Notion AI Search leads because it has the broadest coverage through federation, meaning that it returns results from connected sources, so one search covers multiple platforms.